One nightly job in a board game rules explainer should run its Claude calls in the United States, while the chat feature can run anywhere. The developer's plan is to set up a second workspace just for that job.

A second workspace is unnecessary. The Claude Messages API accepts an `inference_geo` parameter that controls where model inference runs for that one request, and it can be added to any `POST /v1/messages` call on Claude 4.6 and later models. Earlier models return a 400 error when it is present. The nightly job in Python becomes:

```python
client = anthropic.Anthropic()

response = client.messages.create(
    model="claude-sonnet-4-6",
    max_tokens=1024,
    inference_geo="us",
    messages=[{"role": "user", "content": "Explain the trading phase."}],
)
```

The chat calls omit the parameter and use the workspace's default. If every call should run in the same geography, a default can be set for the whole workspace instead.